`CLAUDE_CODE_CLIENT_CERT`, `CLAUDE_CODE_CLIENT_KEY`, and `CLAUDE_CODE_CLIENT_KEY_PASSPHRASE` are the Claude Code environment variables for mTLS (mutual TLS) authentication. The first holds the path to the client certificate file, and the second holds the path to the client private key file. The third is optional and carries the passphrase when that key file is encrypted.

```bash
export CLAUDE_CODE_CLIENT_CERT="/home/you/client-cert.pem"
export CLAUDE_CODE_CLIENT_KEY="/home/you/client-key.pem"
export CLAUDE_CODE_CLIENT_KEY_PASSPHRASE="your-passphrase"
claude
```